Some Claude models lack programmatic tool calling, and that matters for web search versions `web_search_20260209` and later, which by default run search from inside code execution for dynamic filtering. A Claude API request that pairs such a model with that default is rejected with a 400 error whose message names the fix. The fix also serves anyone who simply wants search without dynamic filtering: put `allowed_callers: ["direct"]` on the web search tool.

```json
{"type": "web_search_20260209", "name": "web_search", "allowed_callers": ["direct"]}
```